A log column in a Claude API project might record the arrival of the very first token, even a thinking token, or it might record the first output that follows the thinking. The timing code or the logs themselves reveal which event is captured. Anthropic's latency terminology calls the first event time to first token and the second time to first visible output, yet in common use either one may be labeled "TTFT".